# Adding a User to an RBAC Group in a Claude Enterprise Organization

The Claude API has an endpoint named Add RBAC Group Member, whose job is to place one User into one RBAC Group. It belongs to the RBAC Groups API, which is offered only to Claude Enterprise organizations. An organization that is not on Claude Enterprise has no access to this endpoint or to the rest of the RBAC Groups API.

The request is a `POST` to this path:

```
/v1/organizations/rbac_groups/{rbac_group_id}/members
```

Two identifiers define the operation, and they travel in different parts of the request. The group is named in the URL through the path parameter `rbac_group_id`, a string holding the ID of the RBAC Group. The person being added is named in the request body through `user_id`, a string holding the ID of the User.

One class of group is outside the endpoint's reach. Some RBAC Groups are provisioned by an identity provider, and these have the source type `"scim"`. The API cannot modify the membership of such a group, so Add RBAC Group Member cannot put a User into it.

The endpoint sits among the beta organization endpoints of the Claude API reference. When a call succeeds, the return value is a `BetaRBACGroupMember` object, the record of the User's membership in the group.